Chat titles, code, outputs, and any chats or project memories that arrived as files all become visible to teammates when certain Claude projects are shared. This applies to projects brought over from the closed Claude Science desktop app. They can be shared on a Team or Enterprise plan with the usual **Share** button in the project, so look through the files before selecting it.